Marisol trains warehouse supervisors and wants to run a hands-on session in which they build an agent that reviews late shipments. She opens Anthropic's agent-sdk-workshop repository and finds ready-made agents for chief-of-staff, customer-support, SRE and account intelligence work, none of them about logistics.

What she needs is a new breakout. A breakout is the workshop's unit for one use case: an agent with its own config, mock data and README that attendees run and improve. Adding one is how the repository handles a use case the four existing breakouts don't cover. Marisol copies the template, designs the scenario, creates mock data, writes a starting config and a README, adds the breakout to the index, and tests it. The first step is one command:

```bash
cp -r extend/_template 02-breakouts/my-agent
```